**My cron job goes straight into updating Claude project tags. A senior dev says it needs a preflight call. Which one, and why?**

Start every run with List Project Tag Keys, part of the Claude Admin API's project tags beta:

```
GET https://api.anthropic.com/v1/organizations/apps/project_tag_keys
```

If that request returns a `404` error, stop the run instead of continuing into the per-project calls. When it succeeds, you have the current tag keys to work from rather than a copy saved from an earlier run.

While you're revising the job, check how it handles project IDs. Treat each one as an opaque string: don't parse it, reformat it or change its case, and send it unchanged as `{claude_project_id}`.